**Q: I set up a lot of new projects and staff them. What does the Harvest plugin give Claude to work with for projects, tasks and assignments?**

Eight of the tools listed for the Harvest plugin for Claude relate to projects and tasks. For creating things, there are `create_project` and `create_task`. For connecting tasks and people to a project, there are `add_task_to_project` and `assign_user_to_project`. For looking things up, the plugin lists `get_project_budget`, `list_projects`, `list_tasks` and `list_project_assignments`. Because the plugin acts as the signed-in person, it can only see or change the project information that your Harvest role and permissions allow.